Confirmed OpenSciEd (OSE) use adds three non-negotiable elements across all tiers in the science reference of Anthropic's `k12-lesson-differentiation` skill. All tiers contribute to and revise the class consensus model: Below gets a partial model template, At a blank model, and Above extends the model to account for an additional case. All tiers add to and reference the driving question board (DQB). The CER (claim, evidence, reasoning) structure stays consistent and only the frame support differs: sentence support for Below, prompt only for At, and counter-argument plus rebuttal added for Above.